**Running or publishing Actors from Claude**

Someone who wants to run a ready-made cloud program for scraping, automation or data processing, or to build and publish one, can add a plugin for that from the Claude marketplace. These serverless programs are called Actors, and they come from a company that its own plugin listing calls the largest marketplace of tools for AI. That company is Apify, and the plugin carries the same name.